Two identical deployments from one request would be a problem, and so would paying twice for the same external job. An application can prevent this by checking, when a tool is called, whether that work already exists, and answering with the running job or its saved outcome. The check matters for async tools on the Claude Messages API because Claude, in rare cases, leaves a late result unused and issues a repeat call to the same tool.